# Decision guide: halting or resuming workflow runs in Claude Managed Agents

A workflow run is a background execution of a multi-agent program that a session's agent wrote. In Claude Managed Agents (beta on the Claude API, Claude Platform on AWS, and Claude Models on Google Cloud (Anthropic managed)), you steer runs by talking to the agent.

**Pick the event by goal**

| Goal | Send | Effect |
| --- | --- | --- |
| Stop only the agent's current turn | `user.interrupt` with no `session_thread_id`, or with the primary thread's ID | The turn stops and every run stays open. Runs might pause or continue, and events might not show which. |
| End the runs | `user.message` asking the agent to stop its runs | A stopped run ends with `result` `{"type": "stopped"}`. |
| Resume after an interrupt | `user.message` asking the agent to continue its runs | Interrupted runs might be waiting for this message. |

**Check the session's state before sending a message**

Two idle states refuse a `user.message` with a 400.

If the stop reason is `requires_action`, tool calls are waiting on your client, so answer them first. A session with async tools can take the message without that step.

If the stop reason is `budget_reached`, raise or remove the session's budget first. This applies even when all you want is to stop the runs. The change has a side effect: runs that the budget paused resume, unless an interrupt paused them as well.

Once the session can accept messages, the stop request in the Python SDK looks like this:

```python
client.beta.sessions.events.send(
    session_id,
    events=[
        {
            "type": "user.message",
            "content": [{"type": "text", "text": "Stop all of your workflow runs."}],
        },
    ],
)
```